The on-demand webinar "Advancing Claude for Financial Services" includes live demonstrations in three areas. The first is real-time market intelligence, the second is native Excel workflows, and the third is autonomous execution capabilities. These demonstrations form part of the webinar's look at how leading financial services institutions use Claude to transform their operations.